**`event_deltas[]` in Claude Managed Agents**

`event_deltas[]=agent.message` is an opt-in parameter for a Claude Managed Agents stream URL that turns on live text previews. With it, the stream emits `event_start` and `event_delta` events while the model is still writing.

```
event_deltas[]=agent.message
```

These preview events exist only on the stream. They are best-effort and are never persisted. The buffered `agent.message` event that follows them is the record of what the agent said.